Fleet installs of Anthropic Sandbox Runtime (srt) on Windows that run as SYSTEM work because the sandbox account's password is kept machine-wide. For the same reason, a rotation by one user updates the copy everyone else reads. The password is random, belongs to the `srt-sandbox` local account, and is created by `windows-install`, which also adds the `sandbox-runtime-users` local group and machine-wide Windows Filtering Platform (WFP) filters keyed on that account's SID. It sits DPAPI-encrypted in the registry location `HKLM\SOFTWARE\sandbox-runtime`.